**Removing an MCP server that came with a plugin**

*A server showed up in `/mcp` after I installed a Claude Code plugin. I figured I could delete it from there, but I only want that server gone, not the whole plugin.*

You can switch it off there, but not remove it. Plugin-provided MCP (Model Context Protocol) servers are added and removed by installing or uninstalling the plugin, not with `/mcp` commands. They do appear in `/mcp`, with indicators showing that they come from plugins.

For your case, toggle the installed plugin server off in `/mcp`. That stops Claude Code from connecting to it and leaves the plugin in place. To remove the server altogether, uninstall the plugin.